**Two pollers, one setup call**

On an internal test server with no login, Marek starts two agents that both poll for messages in the same Slack channel. His setup code runs only once, and he wonders whether the second agent was missed.

It was counted under the same lease. In the non-normative SDK guidance of SEP-3415, the MCP Events extension (Final, created 2026-10-05), a server SDK tracks `events/poll` subscriptions as leases, firing the `on_subscribe` hook when a new lease key first appears. The key is:

```
(principal-or-null, eventName, canonicalHash(arguments))
```

The principal is the MCP identity used for authorization, the same one that tools use. An unauthenticated server has none, so all callers share one lease per `(name, arguments)`. Marek's two agents sent the same event name and arguments, which produced one key. A different channel argument, or a different principal on an authenticated server, yields a separate lease.